# How the "Ship Your First Managed Agent" workshop divides the work

"Ship Your First Managed Agent" is a workshop in the GitHub repository anthropics/cwc-workshops that teaches Claude Managed Agents. Its project file for Claude Code, `ship-your-first-managed-agent/CLAUDE.md`, sets the division of labour: Claude Code writes all the code, and the participant pastes one prompt per part and then talks to the agent that was built.

Participants phrase their requests in their own words, so the file tells Claude Code to match intent rather than wording. "Get the agent online" or "start" asks for Part 1. "Give it a team of investigators" or "add multiagent" asks for Part 2. "Give it memory" or "make it remember" asks for Part 3, and "let it write a postmortem PDF" or "add the report" asks for Part 4. The word "next" means the lowest-numbered part that is still a stub, that is, a part whose functions in `agent.py` are placeholders that raise `NotImplementedError`.

Claude Code is to complete one part per request and then stop, even when the next part's stubs are visible and look easy. Parts go in order, so an earlier unfinished part is done first and Claude Code says so. The only exception to the one-part rule is an explicit request for all of it, such as "build everything". The later stubs must keep raising `NotImplementedError`, because the workshop's dashboard uses them to show which parts are on.

Explanations follow a vocabulary rule as well. The file asks Claude Code to use the platform's exact names: agents, environments, sessions, events, skills, custom tools, multiagent, threads, memory stores and session outputs.